A language tutor named Mateo wants a practice page that answers each student's sentences with fresh AI replies. A fixed worksheet can't do that, and he wonders whether something built inside the Claude app could talk back to Claude while a student uses it.

As of Anthropic's July 25, 2025 announcement, it can. Claude can create artifacts, the pieces of work it builds with a user in the Claude app, that interact with Claude through an API. That connection turns an artifact into an AI-powered app. Anthropic describes these as apps "where the economics actually work for sharing," since each user's API usage counts against that user's own subscription.

Mateo would enable the interactive capability in the Claude app, describe the practice page, and have Claude write the code.